# Frequently asked questions about switching models in Claude Managed Agents

These answers cover Claude Managed Agents, which is in beta (header `managed-agents-2026-04-01`). On Amazon Bedrock, some migration details differ.

**Will my agents pick up a newer Claude model by themselves?**
No. Claude Managed Agents leaves each agent on the model that you configured. Retirement dates are listed on the Model deprecations page, and everything that uses a model has to be updated by you before that model's date.

**What do I send to change the model?**
Send `model` as an object. It holds the ID of the new model plus every setting that you decided to keep, such as `effort` or `inference_geo`. The update replaces the entire `model` value, so an omitted setting is reset. If you are also revising prompts or changing the advisor (the second model that an agent consults), put those changes in the same update.

**My agent runs in fast mode. Does that carry over?**
Only if you ask for it. Add `speed` with the value `"fast"` to the `model` object, provided the new model supports fast mode. Without it, the speed becomes `"standard"`. Fast mode is billed at premium prices, and a setting that the new model doesn't support produces a 400 error that leaves the agent unchanged.

**We keep our agents in files and run `ant apply`. Can I make a quick API call instead?**
Edit the agent's file and place the `model` object there. After an update made by any other route, your next `ant apply` refuses to run.

**Our code sets its own model when it creates a session. Is updating the agent enough?**
It isn't. That code uses a model override, and the override needs the new model and its settings as well.